**I'm adding a model picker to our settings screen and really don't want to maintain a hardcoded list of Claude models. Any better idea?**

Populate it from the Models API. When it became available in the Claude API without a beta header on December 17, 2024, it was described as doing three jobs: querying available models, validating model IDs, and resolving model aliases to their canonical model IDs.

All three suit a settings screen. The query fills the dropdown. Validation checks an ID that someone typed in or saved earlier. Alias resolution takes an alias, an alternate name that points to a model, and returns the canonical ID behind it, so you can display precisely which model was chosen.